Inference geo, the Claude data residency setting for where a model runs, currently accepts exactly two values in `inference_geo`. `"us"` confines inference to US-based infrastructure, and `"global"` allows any available geography. No other region can be selected. Claude API rate limits aren't divided by geo either: they are shared across all geos, so `"us"` requests and `"global"` requests count against the same limits.